# Briefing: the Calendar reference in the Zoom plugin for Claude

The GitHub repository anthropics/knowledge-work-plugins holds a partner-built Zoom plugin, a Claude plugin for planning, building and debugging Zoom integrations. Its rest-api skill contains a file named `references/calendar.md`, which inventories the endpoints of the Zoom Calendar API.

**Where the content comes from.** The file mirrors the official Zoom API Hub OpenAPI document for Calendar. Its methods and paths are generated from the `paths` object of that document. The canonical OpenAPI JSON is at https://developers.zoom.us/api-hub/calendar/methods/endpoints.json, and the base URL for requests is `https://api.zoom.us/v2`.

**How much it covers.** The inventory counts 28 endpoint operations, 16 path templates and 7 tags. A tag is a named group of operations.

| Tag | Operations |
|---|---|
| events | 9 |
| acl | 5 |
| calendar list | 5 |
| calendars | 4 |
| settings | 3 |
| colors | 1 |
| freebusy | 1 |

**What to use it for.** The file is intended for endpoint discovery and inventory. It directs readers to the skill's `examples/` directory for orchestration patterns, and it warns that the examples are not the canonical source of path names.

**What must be checked elsewhere.** The reference notes that scope names are defined per operation and are frequently granular. It tells developers to check the Zoom API Hub page for an operation to find its exact scopes before implementing it.